When a third shift runs past midnight, the day a number is assigned to depends on where the plant draws its day boundary. For that reason, Anthropic's Claude for Manufacturing plugin always prints the production day and the day-boundary convention, as in "Production day: Aug 31, 2026 · day starts 07:00". The same block names the site, gives a "data as of" time, and labels the run's publish time "Updated", a word replaced by "Generated." on a fallback page offered in the conversation. This block is the header of the morning-plant-pulse skill's Operations Command Center.